# Design note: one request builder for many Claude API configurations

A cost eval tests many variants of one agent, so it helps to assemble each Messages request from switches. This design follows the agent function in the Claude Cookbook guide "Cost Optimization on the Claude API" (August 9, 2026) and uses the Anthropic Python SDK. `HAIKU` is an application constant holding the Haiku model ID.

```python
def build(model, system, effort="high", betas=None,
          cache=False, cache_system=False):
    create = client.beta.messages.create if betas else client.messages.create
    extra = {}
    if model != HAIKU:
        extra |= {"thinking": {"type": "adaptive"},
                  "output_config": {"effort": effort}}
    if cache:
        extra["cache_control"] = {"type": "ephemeral"}
    if cache_system:
        system = [{"type": "text", "text": system,
                   "cache_control": {"type": "ephemeral"}}]
    if betas:
        extra["betas"] = betas
    return create, system, extra
```

**`betas` selects the method.** Beta features require `client.beta.messages.create` together with a `betas` argument. With no betas, the standard `client.messages.create` is used.

**`effort` travels inside `output_config`.** Adaptive thinking is requested with `thinking={"type": "adaptive"}` and the effort level with `output_config={"effort": "high"}`. Both are skipped for Haiku, which according to the guide takes neither.

**Caching has two independent switches.** The `cache` flag passes `cache_control={"type": "ephemeral"}` at the top level of the create call, which is how the guide's agent enables prompt caching for a request. The `cache_system` flag turns the `system` string into a list holding one text block with its own `cache_control`. That explicit breakpoint lets later requests, such as the next tasks in an eval, read the static prefix from cache instead of writing it again.

The caller passes the returned values along with `model`, `max_tokens`, `tools` and `messages`.